A supplier catalog matching agent watches its token count and applies new settings on the very call that tips the history into being summarized. That call now shows a large, unexpected charge.

The summarizing step is compaction on the Claude API, and its pass can read the context from the prompt cache if the prefix is unchanged. Anthropic tested this timing on August 25, 2026, with six triage-agent sessions on Claude Sonnet 5 and the 5-minute cache. Switching from low to default effort and adding a tool on the request that triggered the first compaction cost $0.92 per session. The summarization pass wrote the 81,000-token context to the cache instead of reading it, costing $0.21 rather than $0.04. With the same changes on the first request after the compaction, sessions cost $0.75.

On Claude Sonnet 5, the agent should send the triggering request unchanged and apply both changes on the next one.